**`attestation` is null after my script ran. My fault?**

*Slightly panicking. Last week a control in our Compliance API Security posture response had an attestation. I ran my new read script today and that control's `attestation` is `null`. Did the call close it out?*

Your script didn't cause it. Calling the Security posture endpoint ends no attestation, however often you call it. Two other points are worth knowing. First, a `null` in a control's `attestation` field does not prove that nobody attested, since the response doesn't show every attestation. Second, results can change with no setting changed, for example when an end date comes. Look for the explanation in the attestation itself, and keep running your reads.